`upstream` and `database` are two checks that can carry the state `failed` when the readiness check of a self-hosted Claude Managed Agents server answers `not_ready`. Finding the failed one identifies the problem on the development Compose stack. A failed `upstream` check means that the Claude API turned down your Claude API key. A failed `database` check has two possible meanings: the database refused the server's login, with a wrong password as one example, or a connection to the database that was already open broke.